**Q: Reviewing a teammate's pull request: there's a branch that throws away the last response of a resumable turn entirely. Seems wasteful. Is there ever a reason for that?**

Yes, one rare case calls for it: `schema_enforcement_failed`. Normally, when a turn that uses Resumable Messages ends with a value such as `end_turn`, you add the last response's `content` to the turn's `assistant` message and carry on with the next `user` message. With `schema_enforcement_failed`, the application discards that response instead, so its `content` never joins the `assistant` message.

While you're reviewing, confirm that the branch also skips tool execution, because the tool calls of that response must not be run. Resumable Messages are a beta feature of the Claude API, enabled with the `resumption-2026-10-08` header, in which one assistant turn spans several requests.